An immunologist is about to email a collaborator for single-cell data to help interpret her lymph node slides. The collaborator keeps several versions of the file, so she has to say which one she needs.

For DestVI deconvolution, which estimates cell type proportions at each spatial spot, the single-cell reference must meet two requirements: raw counts and cell type annotations. That is what she should request. The scvi-tools skill in Anthropic's bio-research plugin loads the reference with scanpy's `sc.read_h5ad`, reads the annotations from `obs['cell_type']`, and copies the counts into `layers["counts"]`:

```python
adata_sc = sc.read_h5ad("reference_scrna.h5ad")

print(f"Reference cells: {adata_sc.n_obs}")
print(f"Cell types: {adata_sc.obs['cell_type'].nunique()}")
print(adata_sc.obs['cell_type'].value_counts())

adata_sc.layers["counts"] = adata_sc.X.copy()
```

The printed lines tell her how many cells and cell types arrived. The CondSCVI reference model later uses both the `counts` layer and the `cell_type` labels.